Samsara MCP is a plugin listed in the Claude marketplace that connects Claude to a user's Samsara account. Its listing describes the purpose as running day-to-day fleet operations from one place, with live Samsara data taking the place of exports and spreadsheets. The plugin's short description reads: "Ask Claude about your fleet and get answers from live Samsara data." A user adds it from the marketplace page with the Add to Claude button.